**Getting CSS and JavaScript into an MCP App's UI**

Stylesheets and scripts need deliberate handling when building an MCP App, the Model Context Protocol's way of offering an interactive UI. A developer whose app ships CSS and JS assets can fold them into the HTML file using a tool such as `vite-plugin-singlefile`, or can configure the Content Security Policy (CSP) instead. One of those steps is necessary because the UI resource ends up rendered inside a secure iframe whose CSP configuration is deny-by-default.